**Four Harvey Features Compared: Input, Reach, and Output**

Harvey is a legal AI platform powered by Claude. Its Claude Marketplace listing describes drafting, document analysis, legal research, and contract review as separate capabilities, and they differ in the material they work from and in what they hand back.

**Drafting** begins with a request for a first draft of any legal document, whether a contract, brief, memo, or filing. Harvey draws from the firm's precedents and adapts the draft to the matter, so that lawyers, in the listing's words, "start with something real."

**Document analysis** works on files that the user uploads: contracts, filings, or case materials. Questions can span thousands of documents at once. Harvey reads across all of them, answers, and shows exactly where in the documents it found support.

**Legal research** searches across 500+ legal sources in 60+ jurisdictions. The result is a clear answer with citations that the legal team can verify.

**Contract review** takes any agreement and runs it against the firm's playbook, its set of negotiating positions. The output is a redline, a marked-up version of the agreement, delivered in minutes, so lawyers see what to push on before they get to the table.

Document analysis and legal research both answer questions and point to their support, one in uploaded files and the other in cited legal sources. Drafting and contract review each produce a working document, shaped by precedents in the first case and by the playbook in the second.